**Reach of a parent-level Compliance Access Key**

A Compliance Access Key is the credential used to call the Claude Compliance API. When the key covers a Claude Enterprise parent organization, its reach extends to every linked organization beneath that parent. Directory calls made with it, such as listing organizations, return data from all of those linked organizations, which means that a single key reaches the entire organization tree.